**Troubleshooting: a Claude Agent SDK run stopped at a limit or spent more than its cap**

*Symptom: the run ended before the task was finished.*
Check the `subtype` of the `ResultMessage`, the message that marks the end of the agent loop. `error_max_turns` means a turn reached `max_turns` (Python) or `maxTurns` (TypeScript), the maximum number of turns. `error_max_budget_usd` means a turn reached `max_budget_usd` or `maxBudgetUsd`, the estimated spend at which the loop stops. Neither limit applies unless you set it. Both are fields on `ClaudeAgentOptions` in Python and `Options` in TypeScript.

```python
if isinstance(message, ResultMessage):
    if message.subtype == "error_max_budget_usd":
        print(f"Stopped: {message.subtype}")
```

*Symptom: spawning a subagent fails with `Budget limit reached`.*
Subagent spend counts toward the same total as the main agent's. Once that total reaches the cap, no further subagent can be spawned, and Claude Code stops the background subagents that are still running. These enforcement behaviors require Claude Code v2.1.217 or later, so check the version if they don't occur.

*Symptom: `total_cost_usd` is higher than the cap.*
This is expected. The cost of a model response is derived from the token usage that the API returns with it, so Claude Code can compare spend with the cap only after the response arrives. The response that reaches the cap completes and is counted. The overshoot can be as large as that one response's cost, plus whatever subagents running at that moment spend before they stop. Set the cap below your real ceiling to leave headroom for it.